**Time in Claude Platform's Usage and Cost Analytics API**

A query to `/v1/organizations/analytics/usage` or `/v1/organizations/analytics/cost` (both in beta) involves three separate notions of time: the range requested, the buckets that divide it, and the point up to which data is complete.

Buckets are optional. `time_bucket_width` has no default, and when it is absent the range is treated as one block: every combination of `group_by[]` values yields one row, and `order_by` ranks the rows from largest to smallest. Setting the width to `1m`, `1h` or `1d` divides the range and obliges the caller to send `ending_at`. Adding `order_by=time` then arranges the rows chronologically, newest first, or oldest first with `order=asc`. A bucket in which nothing happened is left out.

The range that the API reports on isn't always the range that was typed. Both ends round down, to a UTC bucket boundary when a width is set and to the hour when none is. Take a `starting_at` of 14:25 UTC:

| Width | Effective start |
| --- | --- |
| `1m` | 14:25 |
| `1h` or none | 14:00 |
| `1d` | 00:00 the same day |

Two reads with the same timestamps and different widths may therefore describe different periods. They are comparable when both ends sit on a boundary that neither read moves, which means UTC midnight if either uses `1d`.

Completeness is the third notion. Each response carries `data_refreshed_at`, and an `ending_at` at or before a value already seen gives stable results. Closed months remain open to revision, so the invoice is the place to find billed amounts.